`waypoints/02_protocol_metadata.json` is updated when Step 5 of the clinical-trial-protocol skill (Anthropic's anthropics/healthcare repository) completes. Among the fields written are:

```json
"protocol_version": "1.0 Draft",
"regulatory_pathway": "[IDE or IND]",
"protocol_status": "complete",
"final_protocol_file": "protocol_complete.md",
"step_2_status": "completed",
"step_3_status": "completed",
"step_4_status": "completed",
"step_5_status": "completed",
"sections_completed": [1, 2, 3, 4, 5, 6, 7, 8, 9, 10, 11, 12],
"sections_pending": [],
```

IDE is the pathway for medical devices and IND the pathway for drugs. The file's `notes` mark the protocol as a draft for planning purposes that requires biostatistician review, clinical expert review, IRB (institutional review board) approval and FDA feedback.